**Q: What settings make the Claude API summarize my long-running agent's conversation once it hits about 180K tokens? Python.**

Use compaction, the Claude API feature that replaces the earlier conversation with a summary. It's configured as an entry in the `edits` list of `context_management`, together with the beta `compact-2026-01-12`:

```python
betas=["compact-2026-01-12"],
context_management={
    "edits": [
        {
            "type": "compact_20260112",
            "trigger": {"type": "input_tokens", "value": 180_000},
        }
    ]
},
```

The `trigger` has type `input_tokens`, and its `value` is the token threshold at which compaction fires automatically. The minimum threshold is 50K tokens. When compaction fires, serialize the returned block back into the conversation as `{"type": "compaction", "content": block.content}`, and the API drops everything before it on the next request.